**What happens if one subagent throws halfway through a big fan-out? Do I lose everything?**

Not in the Python orchestration-mode example for the Claude API. Each subagent runs inside `run_one`, which turns any exception into text:

```python
def run_one(prompt: str) -> str:
    try:
        return journaled(prompt, lambda: run_subagent(model, prompt))
    except Exception as error:
        return f"(subagent failed: {type(error).__name__}: {error})"
```

Here `run_subagent` is the subagent's loop, and `journaled` reuses or records results by prompt. The failure string takes that subagent's place while the others carry on.

An empty plan is treated differently. When the Workflow tool call contains no usable subtasks, `run_workflow`, the function handling that tool, returns "Workflow error: no usable subtasks were provided." The main loop sends that back as a `tool_result` with `is_error` set to true.